**Q: Branch names and PR titles come from our own repo, so project-artifact can drop them straight into the HTML as they are. Yes?**

No. The project-artifact skill classes any value derived from a branch name or PR title as untrusted markup, and it prescribes escaping in two places. Inside the `artifact-state` JSON, the state block that later refreshes read, every `<` is written as `\u003c`. In the visible table cells of the page, the values are entity-encoded. The skill points to the "Freshness and trust" part of its `SKILL.md` for this rule.